**I copied the Claude Code config from anthropics/cwc-long-running-agents, and now the agent's write to `test-results.json` got denied. Is something broken?**

If the agent had not yet opened any evidence, the denial is intended. The config includes a `verify-gate` hook that denies writes to `test-results.json` until the agent has opened evidence, such as a screenshot or console log, with the Read tool. The project's CLAUDE.md warns Claude about the hook and adds: "Do not try to work around it." According to the config's README, `test-results.json` is the default name of a results file that you create in your project, and `RESULTS_FILE` overrides it. Evidence is tracked at the session level, where any screenshot opened unlocks one write.